**Q: Any concrete example of n8n's AI Workflow Builder getting something complicated right?**

The Claude customer case study on n8n gives an internal one. The AI Workflow Builder, n8n's Claude-powered chat tool for creating workflows, assembled a complex workflow for tracking engineering progress. It correctly used multiple form nodes, one of n8n's node types, on the first attempt. JP van Oosten, Engineering Manager of n8n's AI team, attributed the result to the team's ongoing work on optimizing prompts for specific node types. At the time, those prompts were heavily tailored to Claude Sonnet 4.5.